The BioRender connector for Claude suits conference presentations, conference posters and internal lab meetings. A user describes an experimental workflow or its steps and receives icon and template recommendations. In one example, a presenter who must explain the workflow for protein crystallization asks Claude to find templates showing the process, including protein expression and purification, protein crystallization, and X-ray diffraction. Searching for such templates is free on all BioRender plans.